**Q: Do I need a fund's ISIN to look it up in the Clarity AI plugin for Claude? Often all I have is the fund's name.**

No, an ISIN isn't required. The Clarity AI plugin accepts three ways of searching for an investment fund: by name, by ISIN or by CUSIP. ISIN and CUSIP are both identifiers for securities, so you can use whichever one you hold, or search on the fund's name if you have neither. What comes back is a simulated Article classification, meaning the plugin's estimate of how the fund may be classified under SFDR 2.0, the framework proposed by the European Commission. The result is a simulation of a proposed framework, whichever search method you use.